An edtech company has divided client requests into those eligible for zero data retention (ZDR) and those that aren't. Its own staff also call Claude for testing and internal tools, and the developer has been sending those calls alongside client traffic.

A company offering ZDR to its customers on Claude Platform keeps its own usage in a third place. Depending on the platform, that is a third workspace, account, project or subscription, apart from the two customer groups.

The answer changes if the company plans to adopt Enterprise Frontier Safeguards. It then uses a separate organization for its own usage, so that the traffic moves only once. The developer shouldn't create that organization right away. Its setup should be planned with the Anthropic account team first, because a new organization might start without Legacy ZDR.